The `ant` CLI lists the files of a Claude Managed Agents (beta) session through its `beta:files list` command. `--scope-id` takes the session ID exactly as session creation returned it and filters the Files API results to that session. `--beta` supplies the `managed-agents-2026-04-01` header, which the filter requires.

```
ant beta:files list --scope-id <session_id> --beta managed-agents-2026-04-01
```